**Side by side: rate limits and spend limits on the Claude API**

Developers often say "the limit" as if the Claude API had only one. It enforces two kinds, which differ in what they count and in the period over which they count it.

| | Rate limits | Spend limits |
| --- | --- | --- |
| What is capped | Number of requests and number of tokens | Cost of API usage |
| Time period | One minute | One month |
| Expressed as | Requests per minute (RPM) and tokens per minute (TPM) | Maximum monthly cost |
| Claude Console page | `https://platform.claude.com/spending/rate-limits` | `https://platform.claude.com/spending/spend-limits` |

**Pace.** Rate limits govern how fast an organization can use the API. Because they come in two units, a workload has to be checked against both: its request count against RPM and its token volume against TPM. The API applies these limits with a token bucket algorithm.

**Cost.** A spend limit concerns money over a much longer window. It is the highest amount that an organization's API usage can cost in a month on its usage tier, the level of limits that the organization currently holds.

**Where to look.** The Claude Console, Anthropic's web interface at `platform.claude.com`, keeps the two apart. Someone investigating a burst of traffic opens the rate limits page, and someone asking about the monthly cost ceiling opens the spend limits page.

**What they share.** Both kinds exist for the same pair of purposes: to prevent misuse and to manage capacity.